**`--help` and `--version` in `mcp-inspector`**

`-h` / `--help` depends on whether a mode flag (`--web`, `--cli`, or `--tui`) is present. Without one, the Model Context Protocol (MCP) Inspector's launcher prints its own help and exits; with one, the flag is forwarded to that client. `-V` / `--version` appears in the launcher's help, but the launcher does not act on it. The selected client receives the flag and prints the Inspector version.

```bash
mcp-inspector --help        # launcher's help
mcp-inspector --cli --help  # CLI's help
mcp-inspector -V            # version, through the web client
mcp-inspector --cli -V      # version, through the CLI
```